The system defaults for HTTPS are the right choice for most applications that use the Anthropic Java SDK, because changing the implementations risks losing special optimizations built into them. An application that does have to supply its own SSL socket factory, trust manager or hostname verifier passes its objects to the `AnthropicOkHttpClient` builder. The matching methods are `sslSocketFactory`, `trustManager` and `hostnameVerifier`.

```java
AnthropicClient customSslClient = AnthropicOkHttpClient.builder()
    .fromEnv()
    .sslSocketFactory(yourSSLSocketFactory)
    .trustManager(yourTrustManager)
    .hostnameVerifier(yourHostnameVerifier)
    .build();
```